**SDK thread helper: a failed call keeps nothing you passed in**

The SDK's thread helper for Claude Messages API message threads (beta) discards a call's input when that call fails before a response starts. API errors count among such failures. Whatever messages you handed to the failed call, an async tool's result for example, are dropped, and sending them again is your code's job. Hold on to them until a response has begun.